**Claude Code Q&A: refreshing AWS tokens with helper scripts**

*Did Claude Code ever get a setting for renewing AWS credentials? I log in with `aws sso login`.*

It got two, both in version 1.0.53. They are helper script settings for AWS token refresh, and they differ in how the script runs. The first, `awsAuthRefresh`, is meant for foreground operations, and `aws sso login` is the example that Anthropic's changelog gives for it, so it is the one that matches your login. The second, `awsCredentialExport`, is meant for background operation with an STS-like response. Put briefly, Claude Code 1.0.53 paired `awsAuthRefresh` with foreground refresh and `awsCredentialExport` with background refresh.